Lucía is designing a database table to keep a local catalog of her publishing house's agents, and she has to decide on columns before she writes the import job.

The List Agents endpoint (`GET /v1/agents`) in the Claude API's Managed Agents beta supplies the records. In Anthropic's example response, each agent object has `type: "agent"` and an `id` prefixed with `agent_`, such as `agent_011CZkYpogX7uDKUyvBTophP`. The remaining fields in that example are:

- Descriptive: `name`, `description`, `metadata`
- Configuration: `system`, `model`, `tools`, `skills`, `mcp_servers`, `multiagent`, `execution_identity`
- Version and times: `version`, `created_at`, `updated_at`, `archived_at`

The example shows `archived_at` and `multiagent` as null and `version` as the number 1. It shows `model`, `metadata` and `execution_identity` as objects, and `tools`, `skills` and `mcp_servers` as arrays, so Lucía gives those six fields columns that can hold nested JSON.